**A turn span with no agent ID or input messages**

A Managed Agents turn span from the Claude API may lack `gen_ai.agent.id` and `gen_ai.agent.description`, and also have no `gen_ai.system_instructions` or `gen_ai.input.messages`. All four are left out when the turn ran on an advisor thread. The model in `gen_ai.request.model` is then the advisor's model. To confirm the case in an OpenTelemetry trace, check the agent name on the `anthropic.session.turn` span: `gen_ai.agent.name` reads `anthropic.advisor`.